`fallbacks` lets a request declined by Claude Fable 5.2 be re-run on another model. It is in beta on the Claude API and Claude Models on Google Cloud (Anthropic managed), with the `server-side-fallback-2026-07-01` header. When set as an explicit list, it must contain only Claude Fable 5.2's permitted fallback targets. Code coming from Claude Opus 5.5 should also handle every refusal category in `stop_details.category`. If a fallback or router sends a conversation from Claude Fable 5.2 to Claude Opus 5.5, later turns proceed without Claude Fable 5.2's thinking blocks.